**Which runs honor inbound `TRACEPARENT`**

Inbound `TRACEPARENT` is the W3C trace context variable that tells the Claude Code CLI which existing trace its spans belong to. Only two kinds of run honor it: runs started through the Claude Agent SDK, and `claude -p` runs. An interactive Claude Code CLI session ignores the variable entirely, so supplying it to such a session does not attach the session's spans to an outside trace. Tracing itself is in beta.